**Q: Lines like "I'll start with the product record" are always text blocks, right? My UI only renders those.**

Not always. In a Claude API tool loop with adaptive thinking, such as one on `claude-opus-5-6`, the note Claude writes before a tool call can arrive in either of two forms. It prints as text, or as thinking when the note is a progress update. A UI that renders only `"text"` blocks will miss the second kind. This Python loop shows both:

```python
for block in response.content:
    match block.type:
        case "thinking" if block.thinking:
            print(f"[thinking] {block.thinking}")
        case "text":
            print(f"[text] {block.text}")
```

Set `display` to `"summarized"` in the `thinking` parameter so that thinking blocks have text to print.